Translating business needs into AI opportunities is the job of domain experts, one or more drawn from each major function of a retailer. Knowledge of system integration and data flows comes from technical architects, while optimizing model performance and spotting emerging capabilities falls to data scientists. Anthropic's Enterprise AI Transformation Guide for Retail recommends bringing all three roles into a center of excellence, its term for a specialized team that sustains and expands AI capabilities.